**Removing replaced messages from a TypeScript Agent SDK interface**

An assistant message from the TypeScript Agent SDK can take the place of messages that your application received earlier. When that happens, the replaced ones should come out of your display at the moment the new message arrives. The new `SDKAssistantMessage` identifies them by UUID in an optional array, and that array is the `supersedes` field.

```typescript
// removeFromDisplay is your own UI function
if (message.type === "assistant" && message.supersedes) {
  message.supersedes.forEach((uuid) => removeFromDisplay(uuid));
}
```